The create-group request, `POST /v1/organizations/rbac_groups`, takes a `name` of 1 to 255 characters and produces a Claude Enterprise group with nothing in it: no members, and `role_ids: []`. The new group's `source_type` is `"direct"`, the value for groups the enterprise makes itself rather than receiving from an identity provider. This Admin API call requires `write:rbac_groups`. In the Anthropic Python SDK:

```python
client = anthropic.Anthropic()

group = client.beta.organization.rbac_groups.create(name="Engineering")

print(f"id: {group.id}")
print(f"name: {group.name}")
```